Dana coordinates volunteers for a food bank and writes her own scripts. She wants to set up a blank notes document for each pantry location now and fill in the text later, and she isn't sure what to send.

The Claude API's Create a Memory endpoint (beta, `POST /v1/memory_stores/{memory_store_id}/memories`) adds a text document, called a memory, to a memory store. Its request body has two parameters. The `path` parameter is a string that names the location, in the style of `/projects/foo/notes.md`. The `content` parameter, typed as string or null, is the UTF-8 text of the new memory. An empty string, `""`, produces an empty memory, which is the blank document Dana wants:

```json
{"path": "/pantries/eastside/notes.md", "content": ""}
```

For a location that already has notes, she puts the text in the same field:

```json
{"path": "/pantries/harbor/notes.md", "content": "Deliveries arrive Tuesday mornings."}
```